The stakeholder-summary skill in Anthropic's claude-for-legal repository (commercial-legal plugin) gives Claude three instructions that apply when matter workspaces are enabled in the practice-level CLAUDE.md. Claude loads the active matter's `matter.md` for matter-specific context and overrides. It writes outputs to the matter folder at `~/.claude/plugins/config/claude-for-legal/commercial-legal/matters/<matter-slug>/`. And it never reads another matter's files unless the `Cross-matter context` setting is `on`.